**Minimum Google Cloud permissions to create a CMEK key for Claude?**

To set up customer-managed encryption keys (CMEK) for Claude with Google Cloud KMS, the Cloud KMS API must be turned on, and you must be able to do two things: create key rings and keys, and set IAM policy on them. The role `roles/cloudkms.admin` covers this, and an equivalent set of permissions also works.

Permission to create keys isn't enough alone. Setup includes granting Anthropic's service account two roles on the key, and that step changes the key's IAM policy. These requirements are the same for Claude Platform, Claude Enterprise, and Claude Models on Google Cloud (Anthropic managed).